Some baseline zeros say nothing about a Claude-powered app, because the harness failed and the grader never delivered a real verdict. Such cases must leave the scored denominator before the first round of `/claude-api hillclimb`. Finding them takes more than the sample used for low scorers in general: all zeros are examined, using the runner's failure record, which may be a per-case error field or an errors sidecar. This sorting into harness error or grader verdict is the triage of zero-scoring cases.